A "generated interface", as the `wrap-up` skill in anthropics/launch-your-agent uses the term, is a page or small app that Claude Code builds for the founder in a follow-up session. The skill suggests it when it suits how the founder will actually use their Claude Managed Agent. It can take the form of graphical output for results that want charts, a results viewer that pulls outputs and verdicts via the Files/Sessions API, or a simple way to kick off a run, steer the agent and answer its confirmations.